**Where does the workspace ID go when a Go service talks to Claude Platform on AWS? We'd prefer not to hard-code it, since staging and production use different workspaces.**

An environment variable handles that. The Anthropic Go SDK takes the workspace ID for Claude Platform on AWS from either of two places: the `WorkspaceID` field on the config, or the `ANTHROPIC_AWS_WORKSPACE_ID` environment variable. Setting the variable per environment keeps the ID out of your source.

To construct the client, import the package and call `anthropicaws.NewClient(ctx, cfg)`, where `cfg` is an `anthropicaws.ClientConfig` value:

```go
import anthropicaws "github.com/anthropics/anthropic-sdk-go/v2/aws"
```

The Go SDK's support for Claude Platform on AWS is available in beta.